The access request form for MCP tunnels on Claude Platform lives at https://claude.com/form/mcp-tunnels. Tunnels carry requests from Anthropic through your proxy to an upstream MCP server, and because the feature is in research preview, you submit this request before you can try it. Claude Enterprise is treated separately, under its own guidance titled MCP tunnels in Claude Enterprise.